A founder two months from launching a smart lock wants a plain statement that she is safe from a competitor's patent. The fto-triage skill, in the ip-legal plugin of Anthropic's claude-for-legal repository, will not supply it. Following the practice profile's decision posture, this freedom-to-operate triage never concludes "no infringement." Claude gives one of three outcomes, each requiring an attorney:

- "Product practices every element of Claim X as written; attorney review required before proceeding."
- "One or more elements are not clearly present; attorney review required to assess literal infringement and doctrine of equivalents."
- "Claim construction is dispositive on element [Y]; attorney construction required before proceeding."

Claim construction means deciding what a claim's terms cover. The triage is a structured first look, whereas a formal opinion requires a comprehensive search, full claim construction and element-by-element analysis by registered patent counsel.